Civic IQ's results link to the source document, according to its Claude marketplace listing, which says this means every answer can be checked. Civic IQ searches government data for companies that sell to US state and local government, including solicitations, signals from public meetings, agency contacts and vendor spend. The link on a result lets the user go to the document behind it.